Whether a Claude API service account (a named workload identity that federation rules target) has been archived can be read from one nullable field of its `ServiceAccount` object. A date-time string there, such as `2019-12-27T18:11:19.117Z`, marks the account as archived; the other possible value is null. The field to check is `archived_at`, and its companion `archived_by_actor_id` holds the tagged ID of the actor that did the archiving.